`platform_federation_rule_created`, the Claude API compliance activity for a newly created OIDC federation rule, has six non-optional fields in the `GET /v1/compliance/activities` response. They are `actor`, `applies_to_all_workspaces` (a boolean), `federation_issuer_id` (the issuer the rule trusts), `federation_rule_id` (for example "fdrl_..."), `oauth_scope` and `target_type`. The `target_type` string says what the rule authenticates as, typically "service_account", "user" or "oauth_app". An unrecognized kind is recorded verbatim.